**Our agent accidentally saved a secret into its memory last week. We fixed the memory, but the old text is still in history. Can we wipe it without losing the record of who changed what?**

Yes, that's the job of redaction. Claude Managed Agents memory stores (beta) write an immutable memory version for each mutation, so correcting a memory creates a new version and the earlier one can still hold the secret. Redacting that historical version scrubs its content while the audit trail, meaning who did what and when, stays intact.

Redaction is designed for compliance workflows: removing leaked secrets, removing PII, and fulfilling user deletion requests. It can't be applied to a version that is the current head of a live memory, but your fix already wrote a newer version, so the older one is eligible.